**How Kubernetes pods prove their identity to the Claude API**

Workload Identity Federation (WIF) lets a workload exchange a token from its own identity system for access to the Claude API. On self-managed Kubernetes clusters, such as kubeadm, k3s, OpenShift and on-premise distributions, that token is a projected service account token. It is an OIDC JSON Web Token (JWT) that the cluster signs for a pod, and the cluster's API server plays the role of OIDC issuer. The mechanism is built into Kubernetes itself, and every distribution uses it.

Each token names its workload in the `sub` claim, which has the shape `system:serviceaccount:<namespace>:<service-account>`. A pod that runs as `inference-worker` in the `inference` namespace therefore presents `sub: "system:serviceaccount:inference:inference-worker"`.

The issuer is identified by a URL, which the cluster publishes in its discovery document:

```bash
kubectl get --raw /.well-known/openid-configuration | jq -r .issuer
```

WIF expects the API server to run with the `--service-account-issuer` flag configured. Most distributions set the flag by default, and kubeadm clusters typically use `https://kubernetes.default.svc.cluster.local`. A platform team can confirm the value for developers who lack direct access to the API server configuration.

Anthropic must also be able to check the signature on each token, which requires the issuer's public keys, published as a JWKS (JSON Web Key Set). There are two ways to supply them. The issuer's JWKS endpoint can be reachable from the public internet over HTTPS on port 443. Otherwise, someone fetches the JWKS from inside the cluster and registers it with Anthropic in `inline` mode.